**Helm's deep merge and tunnel routes**

Helm's deep-merge behavior is the reason to avoid relying on `--reuse-values` when upgrading Anthropic's chart for Claude Platform MCP tunnels (research preview). The merge can leave in place a route that you deleted, and it does so silently. The dependable method is to maintain a complete `values.yaml` and hand it to each upgrade with `-f`:

```bash
helm upgrade mcp-tunnel \
  oci://us-docker.pkg.dev/anthropic-public-registry/charts/mcp-tunnel \
  --version 2.1.0 \
  -n mcp-tunnel \
  -f values.yaml
```